Four fiscal years are fetched but three are shown: that is how the S&P Global tear-sheet skill handles historical financials for equity research. The data requested covers revenue, gross profit, EBITDA, net income, EPS, free cash flow, total debt, and cash and equivalents. The oldest of the four years never appears as its own column, since its only role is to supply the base for year-over-year growth. The resulting three-year table is the Financial Summary of the Equity Research Tear Sheet.